After a week of emails with the platform team, a scientist at a startup has collected the cluster details for her binder design run in scattered notes. She asks where they belong so that Claude Code can use them.

For Route B of Binder Gauntlet, Anthropic's plugin that can run GPU steps as Kubernetes batch jobs, they go into `TOOLS.md`, the file in which the user tells Claude how to call each tool. The section titled "Where the GPU work runs" takes these values:

- the context
- the namespace
- the image
- the GPU resource name
- the node selector and tolerations
- the storage class
- a short run id

The guide's `TOOLS.md.example` already has the lines to fill in. The run id also appears in the session's object names, which follow the pattern `<run-id>-<step>-<suffix>`.